"Claude with Amazon Bedrock" and "Claude on Google Cloud" are the two cloud-provider courses in the "Build with the API" group of Claude Academy. "Claude with Amazon Bedrock" has 65 lessons and 8 quizzes and takes 8 hr. "Claude on Google Cloud" has 66 lessons and 9 quizzes and takes 8.5 hr. A completion badge is offered for each.